**`depth` and `ref` on `read_page`**

`depth` and `ref` are optional parameters of `read_page`, the member of the Claude API's browser use toolset (`browser_toolset_20260801`) that returns a page's accessibility tree as text. `depth` caps the tree depth, with a minimum of 1 and a default of 15. `ref` scopes the read to one element's subtree. The executor, your code that runs the browser, should cap the output at 50,000 characters and say so in the returned text, so Claude can narrow the read with either parameter.

```json
{ "depth": 5 }
```